**Q: I'm new to administering our Claude Desktop setup. Does just clicking around claude.ai share anything about my people with a third party?**

One action does. If your organization uses the Enterprise Admin Console, opening the user menu on claude.ai makes the page load a chat script from Anthropic's support vendor. This happens even when the person has no intention of contacting support and never sends a message.

By way of that script, the vendor receives details such as the person's name, email address, account ID, and role. It also learns which organizations the person belongs to. So the trigger is opening the menu, not starting a support conversation.